# Design note: hook fields that substitute values (TypeScript Agent SDK)

Hooks in the TypeScript Agent SDK can supply updated values at four points. Each field sits in `hookSpecificOutput`, the object in a synchronous hook result that is keyed by `hookEventName`.

**Tool input, from `PreToolUse`.** `updatedInput` is a `Record<string, unknown>` placed directly in `hookSpecificOutput`. It sits beside `additionalContext`, `permissionDecisionReason` and `permissionDecision`, whose four values are `"allow"`, `"deny"`, `"ask"` and `"defer"`.

**Tool input, from `PermissionRequest`.** The same field name appears one level deeper, inside the mandatory `decision` object, and only in its allow form. That form can also carry `updatedPermissions`, a `PermissionUpdate[]`. The deny form has `message` and `interrupt` (a boolean), both optional. In this snippet, `newInput` is the record the hook has built:

```typescript
return {
  hookSpecificOutput: {
    hookEventName: "PermissionRequest",
    decision: { behavior: "allow", updatedInput: newInput },
  },
};
```

**Tool output, from `PostToolUse`.** `updatedToolOutput` works for every tool and is the replacement for the deprecated `updatedMCPToolOutput`. The event additionally accepts `additionalContext` and `classifierContext`.

**Displayed text, from `MessageDisplay`.** `displayContent` is shown instead of the delta, the piece of text the hook was given. Leaving the field out, or echoing the delta, keeps the original on display.

Because `updatedInput` is loosely typed, the input schema types exported from `@anthropic-ai/claude-agent-sdk/sdk-tools` help keep interactions with built-in Claude Code tools type-safe. `StructuredOutput` is the exception with no type in that module, as Claude Code builds that tool's input schema from the `outputFormat` schema.